**Q: Is the Claude API memory tool still beta? Same question for web fetch.**

Neither one needs a beta header. On February 17, 2026, Anthropic dropped that requirement for the memory tool and the web fetch tool, along with the code execution tool, the tool search tool, and tool use examples. The same release stated that the web search tool and programmatic tool calling were available with no beta header required. That makes seven features in total that a Claude API request could use header-free from that date. Tutorials written earlier may still show beta headers, since programmatic tool calling and the tool search tool had first launched in beta on November 24, 2025.